A dental clinic's marketing assistant ordered a three-segment talking-avatar video. The first segment has finished rendering, and he wants to know how he gets to review it and what his choices are if the clinic's name sounds wrong.

At this approval gate, QuickDesign's UGC video pipeline (quickdesign plugin, anthropics/claude-plugins-community) tells Claude to surface Segment 1's video URL in the chat. The `--wait -o <seg1.mp4>` step of the generate command prints that public URL. Claude then calls `AskUserQuestion`, a tool that presents structured choices, with three options:

- **Looks right — render Segs 2..N**, recommended if Segment 1 is clean
- **Re-render Seg 1**, to tweak the prompt, reference, duration or quoted speech
- **Cancel the multi-segment plan**

Audio extraction and the parallel rendering of the remaining segments proceed only on "Looks right". For a mispronounced name, the assistant would choose the re-render option.